A line in Claude Code's debug log can show that a project's `AGENTS.md` files were used as a fallback:

```
no CLAUDE.md found; AGENTS.md loaded: <paths>
```

It appears once, repeats after a move to a different project root, and stays out of the transcript because it is sent by `$.ui.log` with `to: "debug"`. The fallback is skipped for a project that has its own `CLAUDE.md`, whether that file is among those handed over or turns up in a `$.fs.ancestors` walk; one the engine loaded and then withheld therefore counts too. This is how the agents-md mod's `prompt.context` hook behaves under `claude-md-or-agents-md`.